**client-review skill (meeting-prep-agent plugin)**

`client-review` is a skill in the meeting-prep-agent plugin of Anthropic's anthropics/financial-services repository on GitHub, defined in `plugins/agent-plugins/meeting-prep-agent/skills/client-review/SKILL.md`. It prepares wealth-management client review meetings. The skill pulls account data together into a concise, meeting-ready format made up of a portfolio performance summary, an allocation analysis, talking points and action items.